Crisis helplines, including the ones that Claude shows in its crisis support banner or in its responses, are free services staffed by trained people. They serve more than the person who is struggling. Someone who is concerned about a friend, a family member or another person can contact a helpline too. The responder can offer guidance on how to approach the situation and how to be helpful to that person. A directory of helplines is available at claude.findahelpline.com.